**Lecture notes: where to economize in a Claude Opus 5 code review pipeline**

An automated reviewer can fail in two ways. It can miss real bugs, which is low recall, or it can raise false alarms, which is low precision. Claude Opus 5 scores high on both measures: each pass finds real bugs at a high rate, and its additional findings are mostly real issues rather than false positives.

A team that wants cheaper, quieter reviews has three places to intervene, and they behave differently.

*Effort.* This parameter determines how much Claude Opus 5 thinks. The `low` and `medium` levels are the primary control for token cost and response time wherever quality holds, and review accuracy does hold at lower effort. That makes a two-stage schedule practical: a fast pass while the author waits, then a more thorough pass later.

*The reporting threshold.* Writing "only report high-severity issues" or "be conservative" in the review prompt looks like a way to cut noise. Claude Opus 5 might follow such an instruction literally and report less. The better arrangement asks for every finding and leaves the filtering to a separate pass, so that finding and selecting become two steps.

*The length of the write-up.* Reducing effort can reduce the volume of thinking, but it does not reliably make the visible response shorter. If the review comments are too wordy, the prompt has to ask for brevity explicitly.

*Discussion question.* A team lowers effort to `medium` and complains that Claude Opus 5's comments are as long as before. Which control did they need? They needed an explicit length instruction in the prompt, because effort addresses thinking, token cost and response time.